Most admin chores at a pharmacy-delivery startup live in Python scripts, and a developer wants one more: tell Anthropic which Google Cloud bucket will hold the Claude workspace's safety data, then save whatever handle comes back.

Customer-owned storage, part of Enterprise Frontier Safeguards (beta), keeps Sealed Safety Data in your own bucket. The Python SDK registers the bucket with `client.beta.organization.external_storage.create()`, passing a `display_name` and a `provider_config` dict with four fields:

```python
client = anthropic.Anthropic()

storage = client.beta.organization.external_storage.create(
    display_name="Claude retention",
    provider_config={
        "type": "gcp",
        "project_number": "123456789012",
        "bucket_name": "acme-claude-retention",
        "region": "us-east5",
    },
)

print(f"id: {storage.id}")
```

The call returns an External Storage, Anthropic's record of the bucket. The handle to save is its `id`, which looks like `estrg_01SDCCSbTxrXDpWc1phhtcfK`. Later setup steps, such as activating the bucket, take that value.